**So the opening user message on an Anthropic deployment isn't a single string in Terraform? I think it's a list of blocks, with documents and images possible as well as text.**

Correct. The `anthropic_beta_deployment` data source in the Anthropic Terraform provider represents it as `initial_events.user_message.content`, a read-only array of content blocks for the user message. The `initial_events` list holds the events sent to each session immediately after creation. Three block attributes are defined: `document`, `image` and `text`. A `document` block has `context`, `source` and `title`, an `image` block has only `source`, and a `text` block has a `text` string with the text content. The system message differs, since `initial_events.system_message.content` is text-only.